A `401` or `403` from the bootstrap server is the likely reason Claude Desktop prompts for sign-in again immediately after the browser sign-in succeeded. The bootstrap server is the HTTPS endpoint an organization hosts to authenticate each user and return that user's configuration. For a `401`, check the `aud` match: the scope that the app requests must produce a token whose audience the server validates. A `403` means that the user authenticated but is not in the entitled group or role.